**Q: We removed an employee from our Zoom account, and now a refresh token returns "The owner of the token does not exist." Could the removal be why?**

It could. The Zoom plugin for Claude lists this message under Zoom OAuth error 4735 in its error reference, and says it means that the user ID of the token doesn't exist. One situation in which this might happen is the one you describe: the refresh token was issued for a user who has since been removed from an account.

The user ID is stored in the token's `uid` field. The recommended mitigation is to verify that the `uid` for the token is valid and entered correctly.